**Getting repository skill files onto the runner**

A skill that is stored in your own repository can only be invoked in a workflow if its files are present on the GitHub Actions runner. For the Claude Code GitHub Action, step order provides this: check the code out first and start Claude second. The step that does the first job is `actions/checkout`, placed ahead of `anthropics/claude-code-action`. With the `.claude/skills/` files in place, you invoke the skill by passing `/skill-name` as the `prompt`.

```yaml
- uses: actions/checkout@v6
- uses: anthropics/claude-code-action@v1
  with:
    prompt: "/skill-name"
    anthropic_api_key: ${{ secrets.ANTHROPIC_API_KEY }}
```